**Chats excluded from Skills over MCP**

Skills over MCP lets MCP servers supply skills to Claude, but these Claude chats don't load them:

* Chats outside the unified Claude experience, which combines chat and Cowork. An account lacks that experience if its message box offers a choice of **Chat** or **Cowork**.
* Chats without a supported model
* Most chats that have **Auto** selected in the model picker
* Chats in an organization with a compliance setting such as HIPAA